The first brief Claude Cowork drafted for a head of compliance was useful, but it didn't read like his team's memos, and he couldn't tell which of its conclusions were shaky.

Two small changes improve the draft. First, he drops a past applicability brief that he likes into the working folder, the folder Claude reads from, and Claude matches its structure and voice. Second, he adds one line to the prompt:

```
flag any provision where you're not sure it applies to us
```

With that instruction, the draft marks the provisions where Claude is uncertain about applicability. He then knows which calls to check first when he reviews the brief.